Whether a custom tool call stays open on the Messages API depends on one value in the `tool_result` block that answers it. To keep the call open because the work is unfinished, the application sets `status` to `"running"`, and the block is then called a running result. To close the call, it sends any other block, for instance one that omits `status` entirely, and that block is called a final result. Both terms come from async tools, supported by Claude Opus 4.8 and newer models.